**Agent SDK: which option turns on streaming output?**

The option is called `include_partial_messages` in the Python Claude Agent SDK and `includePartialMessages` in the TypeScript one. Set it to true.

```python
options = ClaudeAgentOptions(include_partial_messages=True)
```

```typescript
query({
  prompt: "List the files in my project",
  options: { includePartialMessages: true }
})
```

Once the flag is on, the SDK starts yielding `StreamEvent` messages, each holding a raw API event as it arrives. These are an addition rather than a replacement. The `AssistantMessage` objects (complete content blocks) and the `ResultMessage` (final result) that you already handle keep coming as usual, with the stream events interleaved among them.